For work on Reply.io outreach sequences from Claude, several tools carry the word "sequence" in their names. Two begin with add: `reply_add_sequence_steps` and `reply_add_contact_to_sequence`. Three begin with assign: `reply_assign_schedule_to_sequence`, `reply_assign_email_account_to_sequence` and `reply_assign_email_account_to_sequence_contacts`. Two begin with change: `reply_change_sequence_owner` and `reply_change_status_in_sequence`. There are also `reply_archive_sequence` and `reply_compare_sequence_performance`. All of them are among the tools listed for the marketplace plugin Reply.io MCP for Claude.